Nobody at a bike-parts shop can watch the tuning of its product-matching assistant over the weekend. The developer wants the process to end by itself once progress dries up, or once better matching starts making replies slower.

The "until plateau" option of `/claude-api hillclimb`, the recommended stopping condition, covers both cases. The loop ends and reports when either of these happens:

- The target metric improves by less than delta, a minimum gain per round, for K consecutive rounds.
- A guardrail metric regresses outside noise. Guardrails are the other recorded metrics, which must not get worse.

K must be at least 3, because two flat rounds are too few to call a plateau. Delta is set above the eval's noise floor. With match accuracy as the target and latency recorded, the developer picks K = 3, and latency acts as a guardrail.